**Worked example: a team asks whether to switch Claude models**

A team runs a coding agent on the Claude API and wants a lower cost per completed task. Caching is already on, and someone proposes moving to a cheaper model. Their current model exposes an effort parameter, so they sweep effort first. Effort adjusts thinking and tool-call depth while leaving the model in place. It is also the first of the levers, together with budgets, that exchange capability for cost, so the team changes only this one thing and measures it on their eval.

They replay their sample at a lower and a higher value of `output_config.effort`. Most tasks pass at both values, but several pass only at the higher one, and repeat trials confirm the pattern. The curve is mixed, so the team lists the tasks that flipped. Those tasks point to two options: re-running failures at higher effort, or varying effort from one user turn to the next. Because their test suite identifies failures, they try the first, running everything at the lower setting and repeating only the failed tasks at the higher one. They evaluate that as its own change.

Later they do migrate to another Claude model. They do not copy the effort level they chose earlier, because default effort differs by model and the tokens allocated to each level can change between models. They reuse the saved sample and outcome check, start from the new model's own default, and sweep again.